Nobody on the team building a natural-language-to-SQL feature for an analytics dashboard ever chose how hard the model should work on each query. They took whatever Claude Sonnet 5.5 did by default, liked the results, and now want the same setting after moving to Claude Sonnet 5.6.

The setting they inherited is the effort level, and its default differs between the two models. Claude Sonnet 5.5 defaults to `high`, while Claude Sonnet 5.6 defaults to `medium`. A request that names no level moves down a step on upgrade, and the API returns no error to flag it. To stay at `high`, the team sets that level explicitly.

Matching the name doesn't match the amount of thinking, though, because a given level means a different amount on each model. The team should run its own sample queries at several levels on Claude Sonnet 5.6 before settling on one.